**A review that halts on `ambiguous argument 'origin/HEAD...'`**

A `Shell command failed for pattern` error in Claude Code that includes `fatal: ambiguous argument 'origin/HEAD...'` points to a missing git ref. The quoted command can be this one, another `git diff`, or `git log`:

```bash
git diff --name-only origin/HEAD...
```

`origin/HEAD` is the local record of the `origin` remote's default branch. The command that compares your current branch with it to assemble review context is `/security-review`, and without the ref no review begins.